An inference of discrimination often rests on similarly situated employees outside the protected class being treated more favorably, or on the position going to someone outside the class. Such circumstances are the last of four prima facie elements, following protected-class membership, qualification for the position and an adverse employment action. The claim-chart skill in Anthropic's claude-for-legal repository uses this list as a baseline, to be checked against controlling law, for Title VII disparate treatment, citing *McDonnell Douglas Corp. v. Green*, 411 U.S. 792 (1973).